**Q: Most of the requests my agent sees are routine, but a few are really tricky. If I pick one Claude model for everything, am I stuck either overspending or getting the hard ones wrong?**

With a single tier, that is the trade-off. Real agent workloads are usually spiky in difficulty, so one model either over-pays on the easy tasks or under-delivers on the hard ones. Two model routing patterns on the Claude API address it. The advisor tool (beta, enabled with `advisor-tool-2026-03-01`) runs a cheaper model as the driver and keeps a more capable model on call; it works best when a cheap signal gates the consult. Task decomposition splits the work into pieces and assigns each one to the cheapest model that can handle it.